Code review on a restaurant chain's menu updater turned up a risk. The Go handler for paused agent steps begins with "yes" and switches to "no" only in certain branches, so a forgotten branch would let a price change through.

The confirmation pattern for Claude Managed Agents runs the other way round. In the Anthropic Go SDK (under `client.Beta`), the variable starts as deny, and allow is assigned only after the approval check passes:

```go
result := anthropic.BetaManagedAgentsUserToolConfirmationEventParamsResultDeny
if approve(current) {
    result = anthropic.BetaManagedAgentsUserToolConfirmationEventParamsResultAllow
}
```

`current` is the event from `stream.Current()` whose `EvaluatedPermission` is the ask value. `approve` is a function the developer writes: it returns a `bool` after asking a person or applying the application's rule, and it denies when unattended. The `result` then fills the `Result` field of the tool confirmation sent with `client.Beta.Sessions.Events.Send`.